`extra_hosts` is the fix for only some dotless hostnames when self-hosted Claude Managed Agents on Docker Compose is upgraded from 0.17.0 or earlier. A name such as `proxy` in an `issuer_url`, a vault credential, or a URL that an existing session uses stops resolving, yet it must stay because tokens and credentials depend on it. Map it to its address under `extra_hosts` in `docker-compose.yml` for `cma-server` and any `cma-egress` service. Replace every other dotless name for an outside host with the fully qualified name.